**Incident review (illustrative): failures after a calendar plugin connects**

*System.* A scheduling assistant built on the Claude API with Claude Mythos 5.2, a model with preserved thinking. On such models the API accepts a replayed `thinking` block only if the conversation before it matches what the block's `signature` recorded.

*What happened.* Users can connect a calendar plugin in the middle of a chat. When they did, the harness added the plugin's tools to `tools` and re-rendered the top-level `system` prompt to describe them. No message was altered, so the team first ruled out history edits. That was a mistake: the signature also covers the system prompt and the set of tools, and changing either one between requests is a break.

*Effect.* Rewriting content that was already sent has two possible results, `drop_block`, where the reasoning after the edit point is lost, and `error`, where the request fails.

*Why the dashboard misled us.* It counted affected requests and showed 120. A single edit invalidates every thinking block after it, and a stale block fails again each time a later request replays it. Long chats therefore added many entries for one underlying edit. Grouped by conversation, the 120 requests came from 8 chats, each with one first break at the turn where the plugin connected.

*Change to monitoring.* The dashboard now reports, for each conversation, whether it broke and at which turn. Request counts overstate the damage, while the conversation count shows whether the fix worked.